`anthropic-version` and `x-api-key` are the two headers documented for the Delete project endpoint of Anthropic's Compliance API, `DELETE /v1/compliance/apps/projects/{project_id}`. Both take string values, but they differ in one respect: `x-api-key` is optional, while `anthropic-version` is not marked optional. A version header in a curl request to this endpoint looks like this:

```bash
-H 'anthropic-version: 2026-10-21'
```